So that its skills have access to a lawyer's own playbook, each plugin in Anthropic's Claude for Legal collection conducts a setup interview and saves what it learns. All of the plugin's skills then read that saved record. Three routes exist for changing it later: editing it directly, running setup again, or instructing a skill to make the update. The record is owned by the user, is called the practice profile, and is located at `~/.claude/plugins/config/claude-for-legal/<plugin>/CLAUDE.md`.